**BigQuery works for us in Claude Desktop. Do I need a separate OAuth client for Gmail, Drive and Calendar?**

No separate credentials are needed. In Claude Desktop on third-party inference, Google's other remote MCP servers accept the same **Client ID**, **Client secret** and **Authorization server** values (`["https://accounts.google.com"]`) that your BigQuery entry uses.

What differs is per server. The Google Workspace servers (Gmail, Drive, Calendar, Docs, Sheets, Slides and Chat) each have a URL and prerequisites of their own, such as MCP services and APIs to enable in your Google Cloud project. Google lists them at https://developers.google.com/workspace/guides/configure-mcp-servers. The Workspace servers also require **Use this client for an AI-powered agent** to be selected on the OAuth client, so check that on the client you reuse.